**Q: My matter is in a different courthouse from the one our clinic usually files in, but it's the same state. The draft from `/legal-clinic:draft` should still be fine to rely on, shouldn't it?**

Don't assume so. A draft from this skill, part of the legal-clinic plugin in Anthropic's claude-for-legal repository, assumes the state, court and local rules set in the clinic's CLAUDE.md configuration file. The skill warns that caption format, service requirements, page limits, filing windows and substantive rules vary materially across jurisdictions, and even between courts in the same state.

For a matter in a different court or a different state, its instruction is to confirm with your supervisor before relying on any format, deadline or argument in the draft.